**Does choosing Google managed over Anthropic managed on Google Cloud cost me any fallback credit models?**

It doesn't. Both versions of Claude Models on Google Cloud carry the same list for the fallback credit beta, and so do the Claude API and Microsoft Foundry (hosted on Anthropic). Fallback credit is the Messages API feature that discounts a retry on another model after a refusal. The ten models on the shared list are:

- Claude Opus 5.6, Claude Opus 5.5, Claude Opus 5
- Claude Sonnet 5.6, Claude Sonnet 5.5
- Claude Fable 5.2, Claude Fable 5.1, Claude Fable 5
- Claude Mythos 5.2, Claude Mythos 5.1

One difference remains: on the Google managed version, the token is bound to your caller identity. Microsoft Foundry (hosted on Azure) has its own shorter list: Claude Opus 5.5, Claude Opus 5, Claude Sonnet 5.6, and Claude Sonnet 5.5.